`Anthropic\Client` is the entry point for the tool runner in the Claude API's PHP SDK, a beta helper that executes tools when Claude calls them. After `$client = new Client();`, the call `$client->beta->messages->toolRunner(...)` receives the token limit, messages, model and tools as named arguments. The returned runner is iterated with `foreach`, which yields Claude's messages. `$getWeather` and `$calculateSum` stand for `BetaRunnableTool` objects defined beforehand.

```php
use Anthropic\Client;
use Anthropic\Messages\Model;

$client = new Client();

$runner = $client->beta->messages->toolRunner(
    maxTokens: 1024,
    messages: [
        ['role' => 'user', 'content' => "What's the weather like in Paris? Also, what's 15 + 27?"],
    ],
    model: Model::CLAUDE_OPUS_5_6,
    tools: [$getWeather, $calculateSum],
);

foreach ($runner as $message) {
    // handle $message->content
}
```